An administrator who wants Claude Code's sandboxed commands to reach no host at all can empty the list in `sandbox.network.allowedDomains`. The cost is that `git` can no longer work against the organization's Git host from inside the sandbox, and package installs fail there too. For shorter retention of local session data, `cleanupPeriodDays` can be set lower, for example to `7`. Both are optional tightening steps for the HIPAA settings example (`examples/settings/settings-hipaa.json` in anthropics/claude-code), which as shipped puts a working developer setup ahead of the tightest possible one.